An engineer at a media company is writing the error handler for a tool that clears Plugin installation settings. His code lumps every 403 together and logs only the status number, which leaves the on-call team with little to go on.

The tool calls Remove Plugin Installation Setting, `DELETE /v1/organizations/plugins/{plugin_id}/installation_settings/{target}`, in the Plugins API for Claude Enterprise organizations. Like any method of the Claude API, it can return the general HTTP errors. It also has a specific error code of its own: `sandbox_egress_restricted`, which comes with HTTP status 403. The code appears in the response body as the value of `error.details.error_code`. His handler should therefore parse the body of a 403, read that field, and log `sandbox_egress_restricted` when it is present, so this case can be told apart from other failures.